The tool runner, a beta helper in the Claude SDKs that automates the tool-use loop, repeats the same four steps on every iteration. First it sends a request to the Messages API using its current state. Next it yields the response message to your loop body. Your loop body then runs, and there you can read the message and optionally change the runner's state before the next API call. Finally, once the body returns, the runner checks whether you modified its message history.